**How Claude gets an OAuth client identity**

For users to sign in to a Model Context Protocol (MCP) server with OAuth from Claude, the authorization server has to know Claude as a client. Developers whose servers lack support for self-registration can supply that identity by other available means. Where the authorization server does allow it, Claude can register itself, and the feature that makes this possible is Dynamic Client Registration (DCR).